**A gateway model list without Claude models in the Claude Office add-ins**

Suppose a gateway that uses `gateway_api_format: anthropic` answers `GET /v1/models` with a list that holds no Claude models. The organization's IT team has two ways out: fix the list, or hand users a model ID to enter manually. The symptom is the same when the list names models but the add-in's test requests to them fail. Either way, the Claude for M365 add-in says it could not retrieve the model list, and it does so on the "Enter model name" screen.